**When the git host won't say whether a repository is private**

A git host sometimes leaves it unclear whether a repository is private. If that repository holds an unpinned plugin marketplace (a `marketplace.json` list of Claude plugins) for Claude Desktop on 3P, nothing from the marketplace installs or updates automatically. The effect is limited to the automatic path: users retain their current plugins and remain able to install and update them on their own. In `main.log`, this situation is recorded as "couldn't check its repository", which is the text to search for when diagnosing it.